**Fetching Claude Academy progress from a shell**

To pull a Claude Enterprise organization's course enrollments from the command line, store an Admin API key that has the `read:academy` scope in the `ANTHROPIC_API_KEY` environment variable, then send a GET request with two headers:

```bash
curl https://api.anthropic.com/v1/organizations/academy/enrollments \
    -H 'anthropic-version: 2026-10-21' \
    -H "Authorization: Bearer $ANTHROPIC_API_KEY"
```

This command reaches List Academy Enrollments in the Claude API. Organizations on Claude Platform (Claude Console) have no access to it, and neither do those with HIPAA readiness enabled.